# Worked Example: When Do Purchased Claude Usage Credits Expire?

Dana subscribes to Claude Max and buys usage credits, the purchased balance that covers usage beyond the included limits of Pro, Max, and Ultra plans. She acquires credits three times.

| Purchase | Date | Outcome under the general rule |
|---|---|---|
| One-time purchase | November 20, 2026 | Does not expire |
| Usage bundle | January 15, 2027 | Expires in January 2028 |
| Auto-reload purchase | March 3, 2027 | Expires in March 2028 |

The dividing date is December 7, 2026. Credits bought before it don't expire. Credits bought on or after it generally expire 12 months after the purchase date, and the rule covers one-time purchases, usage bundles, and auto-reload purchases alike. Whatever remains unused at expiry is removed from the balance. Certain countries may have different expiration dates, which the Consumer Credit Terms cover.

Dana can learn her dates in three ways:

1. **While buying.** She clicks "Buy usage credits," chooses an amount, and clicks "Continue." The expiration date is displayed before she confirms.
2. **At any later time.** The **Usage** page in Settings lists her expiration dates.
3. **By email.** Anthropic emails her before purchased credits expire.

Suppose Dana decides in mid-2027 that she bought too much and cancels her subscription. Cancelling does not get the money back, and neither would deleting her account, because usage credit purchases are non-refundable in both situations. Credits she has already used are never refunded. Exceptions apply where local law requires them or in cases of fraud.